A sales rep asks a friend to build him a lightweight helper that posts in Zoom Team Chat as him, fixes typos afterward, attaches files and sets follow-up nudges. Which single permission covers it?

In Zoom's classic OAuth scopes, as listed by the Zoom plugin in anthropics/knowledge-work-plugins, it is `chat_message:write`: "View and manage current user's team chat messages". With it the app can send, update and delete messages, react to a message, and mark one read or unread. It can send and upload chat files, create a reminder message and delete a reminder, and add, remove or list bookmarks. Scheduled messages can be listed and deleted. On the viewing side it includes Get a message, Get a forwarded message and List user's chat messages. The friend adds `chat_message:write` to the Zoom app, and it works on the current user's messages.